When an administrator of a third-party (3P) Claude Desktop deployment disables Code, users used to see a greyed-out tab for it. That changed on 2026-08-11: from v1.28929.0, the app stopped displaying the tab at all under that condition. The element that disappears completely, rather than appearing greyed out, is the Code tab.